**Incident write-up: a scripted hill-climbing round that left 47 of 180 rows**

**Setup.** A team scripted one round of `/claude-api hillclimb` as a one-shot headless `-p` run. Their eval had 60 cases with 3 repetitions each, so a complete run meant N×R = 180 rows in `v4/results.jsonl`, the results file for round 4.

**What happened.** The eval runner was launched with `run_in_background: true`, copied from the team's interactive habit. The `-p` run ended, and the eval stopped with it. The results file held 47 rows, and `v4/summary.json` did not exist.

**Root cause.** Background work is stopped when a one-shot `-p` run ends. In that mode the eval must run in the foreground.

**Recovery.** The team ran the identical command again, this time in the foreground. Nothing had to be deleted or restarted from zero, because the runner's resume is idempotent at the (case, rep) level. It picked up where it had stopped and brought the file to 180 rows. The same re-launch serves when a runner is stopped at its time limit.

**Follow-up decisions.**
- One-shot `-p` rounds run the eval in the foreground.
- Rounds driven from an SDK session that stays open launch the eval in the background with `run_in_background: true`, as interactive sessions do.
- In background rounds, a completion notification is trusted only after two checks on disk: `vN/results.jsonl` has N×R rows, and `vN/summary.json` exists. A short row count triggers a re-launch of the same command.